**`actor_ids[]`**

`actor_ids[]` filters `GET /v1/organizations/analytics/usage` (Claude API, beta) to usage attributed to specific identities, given by tagged ID: `user_...`, `svac_...` for a service account, or `apikey_...`. An `apikey_` entry matches only usage attributed to the key itself. It misses usage on that key that is attributed to a user or service account. To capture every request a key authenticated, use `api_key_ids[]` instead. Adding `group_by[]=actor` breaks out per-identity values.

```
actor_ids[]=user_...&actor_ids[]=svac_...&group_by[]=actor
```